A developer at a small software agency is building an internal viewer that shows a local session's conversation as alternating chat bubbles. While sketching his data model, he finds a type name in the Claude Compliance API documentation that sounds like a whole list, and he wonders whether one such object holds the entire conversation.

It does not. In the Claude Compliance API's local session messages endpoint, the `MessageListResponse` object represents a single user or assistant turn in a local session transcript. One object therefore corresponds to one bubble in his viewer, either something the user said or something the assistant said.

The endpoint in question is "Retrieve local session messages":

```
GET /v1/compliance/apps/sessions/local/{local_session_id}/messages
```

It reads one local session's transcript, oldest-first by default, so he can draw the turns top to bottom in that order.